Stopping the servers and reading the migration log in a Kubernetes rollback of self-hosted Claude Managed Agents both require the name of the server's Deployment. A label lookup supplies it, and a blank result is the signal to confirm which cluster `kubectl` is using. The command stores the name in a variable called `server`, which later commands use as `$server`:

```bash
server=$(kubectl -n cma-server get deployment -l anthropic.com/role=server -o jsonpath='{.items[*].metadata.name}')
```